**`npm install --save-exact --save-prod` for plugin hooks and scripts**

`npm install --save-exact --save-prod <package>@1.2.3`, run in the root of the plugin folder, is the first step in fixing a hook, skill `` !`…` `` line, or script that runs or installs an npm package. The Claude plugin directory's scan refuses such commands in new plugins, and in updates that add them, for organizations with Verified status. Afterward, commit `package.json` and `package-lock.json`, delete any install command, and call the package with `npx -y`. A tool from the user's own project takes `npx --no-install <tool>`.

```bash
npm install --save-exact --save-prod <package>@1.2.3
npx -y <package>@1.2.3
```